**How many tokens ran on committed capacity?**

Dollar figures can't answer this, because a Priority Tier commitment covers those tokens and they contribute nothing to `amount` or `list_amount` on `GET /v1/organizations/analytics/cost`. Token counts can. In Claude Platform's Usage and Cost Analytics API (beta), call `GET /v1/organizations/analytics/usage` with `group_by[]=service_tier` and read the rows whose tier is `"priority"`. Those rows, marked `service_tier: "priority"`, represent the requests that were served under the commitment.